`axt-verify` prints key hashes when a checkpoint signature fails for the beta Access Transparency transparency log. It shows the hash of every signature on the served checkpoint and the hash of the trusted key whose signature is missing or invalid, each as 8 hex digits. Compare them with Anthropic's published key fingerprints and find the ECDSA key listed as signing on the run date. If the checkpoint has that hash while `axt-verify` trusts a different ECDSA key, install the release carrying the signing key. Every other case, including an unlisted hash, is a security finding.